The content rewrite guide in the seo-ai-visibility skill, part of Anthropic's small-business plugin, sets no target word count for a web page. Its instruction is: "Write until the question is answered, then stop." The guide holds that thin pages fail because they do not answer anything, not because they are short, and that padding a 200-word page to 1,200 words with filler makes it worse for readers and machines alike.